**Status checks slowed down for no reason**

Translators at a subtitling agency complain that job statuses refresh sluggishly. The developer traces the lag to a home-made limiter that holds every call to Claude Managed Agents (beta) under 300 per minute, a number copied from a colleague's note.

That figure belongs to create endpoints, such as those for agents, sessions, and environments. Read endpoints, such as retrieve, list, and stream, have their own limit of 1,200 requests per minute. An organization therefore gets four times as many reads as creates, and the status checks were being held to a quarter of their allowance at best.

The developer splits the limiter in two: creates stay within 300 per minute, and reads stay within 1,200 per minute, both counted for the whole organization. Spend limits and usage-tier rate limits at the organization level still apply.